**I'm pretty new to agents and I learn best by doing. Am I right that the "Tool, skill, or subagent?" workshop at Code w/ Claude 2026 Tokyo was hands-on and not just a lecture?**

Yes. "Tool, skill, or subagent? Decomposing an agent that outgrew its prompt" was designed to teach its decision framework through practice. Participants were to inherit an existing inventory agent of 402 lines and decompose it live on Claude Managed Agents, deciding whether each piece of logic belonged in a tool, a skill, or a subagent. The plan also called for running evals (evaluations of the agent) after every change, in the workshop description's words, "to see what flips." Karan Sampath of Anthropic was the workshop's presenter.